A newly hired analyst at a retail company does not yet know the exact labels that the firm's Defense.com portal uses for the origins of its findings. She thinks in shorthand, such as "pentest" or "m365", and wonders whether she must learn the formal names before she can search.

The Defense.com Threat Analysis plugin for Claude, which connects Claude to a Defense.com portal, accepts this kind of wording. According to its Claude marketplace listing, the plugin supports 200+ source type aliases. A source type is the category of origin of a threat, and an alias is an alternative name for it. These aliases allow natural language queries, and the listing gives two examples: "show me pentest findings" and "get m365 threats". She can phrase her requests to Claude in the same everyday way.